The `cwd` argument of `ClaudeAgentOptions` tells a Python Claude Agent SDK agent which directory to work in, and pointing it at the directory that holds CLAUDE.md, the agent's memory and instructions file, supplies that context. The Claude Cookbook tutorial "The chief of staff agent" (September 12, 2025) keeps the file at `chief_of_staff_agent/CLAUDE.md` and passes `setting_sources=["project"]` alongside `cwd`.

```python
from claude_agent_sdk import ClaudeAgentOptions

options = ClaudeAgentOptions(
    model="claude-opus-5-5",
    cwd="chief_of_staff_agent",
    setting_sources=["project"],
)
```